A quality lead at a language-learning company is told a newer model is available and must decide how to judge it before switching. She asks what signals another team trusts.

Notability, which uses Claude in its study layer Notability Learn, combines several checks. Senior Engineer Matt Todd explained: "We do a lot of qualitative evaluation of model output since there are so many different failure mechanisms." He named the team's top signal too: "Our most important metric when evaluating a new model is user reports via our thumbs up/down buttons."

The process around those signals is gradual. Notability rolls new models out slowly while the team watches perceived performance and builds confidence, and an internal evaluator runs on every release.